Lattice's listing on the Claude marketplace opens its description with an argument about where performance management takes place. It says the work "doesn't happen just in performance management software." According to the listing, it also happens in meetings, feedback, goals and updates, and increasingly in the AI tool a person opens before their email. Lattice MCP, which links Lattice to Claude, is presented as connecting that context into Claude.